In the partner-built Slack plugin in anthropics/knowledge-work-plugins, the `channel-digest` command sets out what each channel's summary should cover and how long it may be. Claude is told to summarize the channel's key activity: main topics, decisions, questions and notable messages. On length and focus, the command says: "For each channel, keep the summary to 3-5 bullet points maximum. Focus on what's actionable or noteworthy."